**I've written Go for years and expect plain gofmt everywhere. Does Anthropic's Go SDK stick to that too?**

It does. The Anthropic SDK for Go uses gofmt, the standard Go code formatter, according to the CONTRIBUTING.md of the anthropics/anthropic-sdk-go repository. Contributors run it through a script that the repository provides:

```sh
$ ./scripts/format
```

This script is separate from `./scripts/lint`, which the same guide lists under environment setup along with `./scripts/bootstrap`. For formatting your changes, `./scripts/format` is the command that the guide names.